**Thinking summaries on Claude Sonnet 5.6**

A thinking summary is a summarized form of the model's reasoning. On Claude Sonnet 5.6, each summary is delivered only once the reasoning has ended. An application that streams summaries from the Messages API therefore has two options: show progress in some other way, or replace the summaries with thinking titles, which are in beta. Applications built on LiteLLM, or on a client that waits for text, also need to avoid timeouts during the period when Claude is thinking.